Tearing down the road trip planner app no longer goes through npm. A developer who used the old claude-cookbooks version of this Claude Managed Agents example may reach for `npm run teardown`, but it no longer exists in the claude-quickstarts version, and neither does `npm run setup`. Setup moved to `./agents/setup.sh` and the `ant` CLI, and teardown is handled by a script in the same `agents/` directory:

```
./agents/teardown.sh
```